**Our company has a BAA and Legacy ZDR. Should I just confirm in the Verification Portal that we have no PHI so we can turn on EFS?**

No, don't make that confirmation. A company that holds both a Business Associate Agreement (BAA) with Anthropic and Legacy Zero Data Retention (ZDR) should not confirm that its current organization is free of protected health information (PHI). That holds for the Verification Portal, and it holds equally for confirming through your account team.

The correct path is to use Enterprise Frontier Safeguards (EFS), the beta ZDR offering for Claude's most capable models, in a new organization. EFS isn't covered under the BAA, so PHI must not be sent to a workspace that uses it.